Competitive sales material that matches what reps actually meet in deals depends on three inputs: what the company's product is, who the competitor is, and which sales scenarios come up most typically. A user who wants realistic output from Claude provides details on all three. With that context, Claude can write battlecards (per-competitor reference cards with talk tracks, objection scripts and positioning) that are grounded in real selling situations.